What a Claude Tag channel stores and what applies to it can differ, because a setting that the channel doesn't store is inherited. The same is true of a Slack workspace. After Terraform clears `model` on a channel, for instance, the value in effect is an inherited one. To read the settings in effect rather than the stored ones, add the following to the Terraform data source for one channel or one workspace (beta API, Claude Enterprise organizations only):

```hcl
include_inherited = true
```